**A moving company with two kinds of agent**

At a moving company, the quote estimator is a home-grown loop around the Messages API, while the crew scheduler was built with the Claude Agent SDK and runs in a process the company operates. The engineering lead wants both hosted the same way and asks how mature the hosted option is.

Claude Managed Agents accepts migrations from either starting point. For the estimator, managed infrastructure replaces most of the loop code that calls the model, runs tools and appends results. For the scheduler, agents, tools and sessions are already familiar concepts; the work is mostly mapping SDK configuration objects to API-side equivalents, and execution moves to Anthropic's infrastructure.

As for maturity, Managed Agents is a beta feature, and its beta header is `managed-agents-2026-04-01`. On Amazon Bedrock, parts of the general migration steps don't apply as written.